**Edits to `def.yml` or `prompt.md` in Claude Approvals**

A change to a custom classifier's `def.yml` or `prompt.md` counts once it is on the default branch, and it ends the classifier's earlier answers. The effect on an open pull request is delayed: the pull request keeps its check until its next evaluation, such as a push or a rerun. That evaluation drops the earlier answer, and the classifier can run again. Claude Approvals is in public beta for Team and Enterprise plans.